**Q: Zoom recordings into my S3 bucket, automatically. Which skills in the Zoom plugin?**

Use `zoom-webhooks` plus `zoom-rest-api`. The `zoom-general` reference skill, in the partner-built Zoom plugin of Anthropic's knowledge-work-plugins repository, lists that pair for its Recording Download Pipeline use case, which auto-downloads recordings to your own storage such as S3 or GCS. The same two skills cover its Recording & Transcription use case, which is about downloading recordings and getting transcripts. The linked files are `use-cases/recording-download-pipeline.md` for the storage pipeline and `use-cases/recording-transcription.md` for downloads and transcripts.